A solo litigator notices that much of his week goes to sorting messages, getting ready for calls and writing progress notes, all scattered over several programs. He asks whether a tool he would use to mark up agreements could handle those chores too.

Anthropic says in its guide "Claude for the legal industry" that businesses use Claude beyond pure legal work, for day-to-day knowledge work such as triaging email, prepping for meetings, drafting status updates and other administrative tasks. It describes Claude Cowork, its product for work across files and apps, as well suited to this multi-app, multi-step overhead. In Anthropic's example, the same tool that redlines an NDA (non-disclosure agreement) in the morning can clear an inbox and prep tomorrow's deposition in the afternoon.